**An MCP server can be named through a hook**

A Claude Agent SDK session may count an MCP (Model Context Protocol) server as named for the first-turn connection wait even though none of its tools appear in `allowedTools` or `permissions.allow`. The cause can be a hook. Seven kinds of event qualify: worktree, elicitation, task, subagent, permission, tool-use, and prompt-submission. When a hook of the `mcp_tool` kind is set on one of these, the server it calls becomes a named server. On Claude Code versions older than v2.1.284, that status did not change how long the first turn waited.